**Q: Reviewing a config file, I found the string `managed-agents-2026-04-01`. Model name? SDK version? What is it?**

It is neither of those. `managed-agents-2026-04-01` is the beta header for Claude Managed Agents, Anthropic's feature for building autonomous agents, which has beta status.

Two similar-looking identifiers turn up in the same kind of code, so keep them apart. A model ID such as `claude-opus-5-6` says which Claude model the agent uses. The tool type `agent_toolset_20260401` goes in an agent's `tools` list and writes the date without hyphens. The beta header spells the date with hyphens after the words `managed-agents`. When you check the config, confirm that the value matches `managed-agents-2026-04-01` character for character.